The governance assessment in Step 3 (Management Research) of the initiating-coverage skill's company research workflow looks at four things: board composition and independence, key board members and their backgrounds, the insider ownership percentage, and the executive compensation structure. The skill is part of the equity-research vertical plugin in Anthropic's GitHub repository anthropics/financial-services.